A freelance developer comes back to the Claude Console after some time away. She remembers a tool there for trying out prompts against a model, and her old notes call it Workbench, but she can't find that name anywhere.

The tool she wants is now called Playground. Anthropic renamed Workbench in the Claude Console to Playground and announced the change in a claude.com changelog entry for API accounts titled "Workbench is now Playground." To get back to work, she opens Playground in the Claude Console. The same changelog entry says that Playground supports every Messages API parameter and includes templates for features like code execution and web search. She also updates her notes so that each mention of Workbench reads Playground.